Who on a team should add test users and publish a Linked billing app in the Claude Platform OAuth beta? Two conditions answer that question. One concerns the app, which has to be set up for Linked billing before this work starts. The other concerns the person doing the work, who needs a specific role in their organization: Admin.